**Q: I've looked all over Claude Code for the switch that stops it from topping up my credits automatically. Where is it?**

The setting isn't in Claude Code. Auto-reload is an optional, independent feature of Claude Console, and it automatically adds API credits when your balance runs low. Open the Billing settings in your Console account to see whether it's on, and adjust it there if you'd rather avoid automatic credit purchases. For a Pro, Max, or Ultra subscriber using Claude Code, auto-reload applies only once you've chosen to use API credits. Declining the API credit option when Claude Code offers it keeps your usage within your plan allocation.